A first-time cost basis calculation in TRES Finance, signalled by the status `ITEM_NOT_FOUND`, is triggered directly once the strategy is confirmed. If the status is `DONE`, the user sees the `lastFinishedAt` time and chooses between recalculating now and viewing existing results. If it is `IN_PROGRESS`, the user is told a run is under way and is asked whether Claude should wait for it. This branching is set out in Step 3 of tres-cost-basis, a TRES Finance plugin skill for Claude Code.